**How to prepare an alignment conversation with a PI or committee**

This procedure comes from "Skill 3: Optimization Function Selection", which belongs to the scientific-problem-selection skill of the bio-research plugin in Anthropic's knowledge-work-plugins repository. Phase 9, named Communication Strategy, covers leading with a chosen evaluation framework in talks, papers and grants, and with a principal investigator (PI) or committee. A framework is a project type, such as basic science or technology, with two axes for scoring impact.

**Use the skill's four lines in the meeting.**

1. Open with the purpose: "I want to make sure we're aligned on how this should be evaluated".
2. State your view: "I see this as [framework], scoring [X] on [axis 1] and [Y] on [axis 2]".
3. Invite a response: "Do you agree, or do you see it differently?"
4. Begin "This matters because..." and explain the downstream implications.

**Draw on page 2 of the Impact Assessment Document.** This document is the skill's written output, and three parts of its second page bear on the conversation.

- Value system alignment records what drives you, how you define success, whose opinion matters and why, and how the project fits your values.
- Potential mismatches to avoid are listed one by one, each with a scenario for when it might happen and a prevention describing how to frame the work.
- The communication strategy has entries for talks, papers, grants and mentors. The mentor entry holds the exact alignment question to ask, your own perspective, and the discussion points that matter for alignment.